# Decision guide: stepping away from a Claude Code session

Each situation below is matched with a feature from Claude Code 2.1.110 (April 15, 2026) or 2.1.111 (April 16, 2026).

**You want Claude to reach your phone.** Version 2.1.110 added a push notification tool for mobile notifications. It had two prerequisites: Remote Control had to be enabled, and so did the "Push when Claude decides" config. One without the other was not enough.

**You want to run commands from a mobile or web client.** Those are Remote Control clients, and 2.1.110 made `/context`, `/exit` and `/reload-plugins` work from them.

**You closed a session that had scheduled tasks.** Reopen it with `--resume` or `--continue`. The 2.1.110 release made both flags resurrect scheduled tasks, limited to tasks that had not expired.

**You want context when you come back.** Session recap exists for that. In 2.1.110 it was turned on for users with telemetry disabled, namely those on Bedrock, Vertex or Foundry and those who set `DISABLE_TELEMETRY`. People who did not want it could opt out in `/config` or set `CLAUDE_CODE_ENABLE_AWAY_SUMMARY=0`.

**You want a thorough code review that runs in the cloud.** Version 2.1.111 added `/ultrareview`, which applied parallel multi-agent analysis and critique. The choice of form depended on the target. Plain `/ultrareview` covered the current branch, while `/ultrareview <PR#>` fetched a specific GitHub pull request and reviewed that.